`claude plugin marketplace` is the group of shell commands for managing Claude Code plugin marketplaces:

```bash
claude plugin marketplace list
claude plugin marketplace update <name>
claude plugin marketplace remove <name>
```

`list` shows the marketplaces, `update` updates the named marketplace's listing, and `remove` removes it, which can uninstall the plugins you installed from it. Inside a session, the matching commands are `/plugin marketplace list`, `/plugin marketplace update <name>`, and `/plugin marketplace remove <name>`.